**An animated explainer that works only at the office**

For a museum exhibit, Jonas made a short animated sequence with Claude through his employer's Team account. At home, on his personal Claude Max subscription, he wants to make a similar one for his brother's bike shop and wonders whether his own plan covers it.

The feature involved is Claude Motion, which is in beta and makes animations as artifacts, the work Claude builds in a panel beside a conversation. Claude Motion is included on the Team and Enterprise plans. Max is a paid plan, yet Motion is not among what Pro, Max and Ultra include, and Free lacks it too.

Being on Team or Enterprise is not always sufficient, because an owner of the organization decides which kinds of artifacts members can use. At the museum, where Motion is available, Jonas can export his animation as an MP4.